**A budget update resumes budget-paused runs**

A budget update that raises or removes the limit on a Claude Managed Agents (beta) session resumes the dynamic workflow runs that the budget paused. Each of them gets a `workflow_run.status_running`, including a run that had no thread at work when it paused. The session goes back to `running`, except when a call is waiting on the client. Don't rely on the update for a run that your own interrupt paused; send a `user.message` asking the agent to resume that one.